The HIPAA status of Claude Managed Agents (beta) is the same for every sub-feature: not eligible. Event deltas, which preview an agent's response text on a live stream while the model generates it, are one such sub-feature and carry that status. The applicable endpoints are `/v1/agents`, `/v1/sessions`, and `/v1/environments`.